A freelance bookkeeper, Tomasz, wants Claude to check with him before it uses one particular action in his accounting connector. Claude's "Always ask" tool permission does this. It is rolling out gradually on Pro, Max, Ultra, Team, and Enterprise plans, and on Team and Enterprise the organization's settings may hide it. To turn it on:

1. On the web or in Claude Desktop, go to **Customize > Connectors**.
2. Select the connector.
3. Open the **Permissions** tab, which shows **Tool permissions**.
4. On the row for that tool, choose "Always ask."

One thing can undo this. If Tomasz picks "Always allow" for the tool, or for the group it belongs to, that choice overrides "Always ask." The override counts even when he makes it inside a chat or on his phone rather than on the Connectors page.